**Q: In Zoom Meeting SDK Web 3.x, I believe I have to initialize the client before I can join a meeting. Have I got that right, and what does the setup look like?**

You have it right. The SDK Upgrade Guide in the partner-built Zoom plugin, in Anthropic's knowledge-work-plugins repository, says that Meeting SDK Web 3.x code must call `client.init()` before joining. The code imports `ZoomMtgEmbedded` from `@zoom/meetingsdk/embedded`, creates a client with `ZoomMtgEmbedded.createClient()`, and then awaits `client.init()`:

```javascript
import ZoomMtgEmbedded from '@zoom/meetingsdk/embedded';

const client = ZoomMtgEmbedded.createClient();

// Must init before join
await client.init({
  zoomAppRoot: document.getElementById('root'),
  language: 'en-US'
});
```

The example passes two options: `zoomAppRoot`, set to the page element with the ID `root`, and `language`, set to `'en-US'`.